**Glossary: four Claude Managed Agents terms introduced on August 7, 2026**

**Advisor.** A second model that a session's primary thread can consult in the middle of a turn to get strategic guidance. The advisor has to be at least as capable as the agent's own model. It is declared in the agent's multiagent roster as a `{"type": "advisor"}` entry, and that entry names the `model` to consult.

**Budget.** A hard cap on what one session may spend, priced at public list rates. The amount is written in cents, so `"500"` means $5. When spending reaches the cap, the session stops starting new model requests and pauses with the stop reason `budget_reached`. Changing the budget resumes the session, and so does removing it. A deployment accepts the same budget and applies it to each session that it starts.

**Inference geo.** The place where model inference runs for an agent. The field is `inference_geo`, and it belongs inside the `model` object when the agent is created. One session can override the agent's value for itself.

**Repository skills.** Skills that a session loads from GitHub. When a session mounts a repository, the platform looks in the `.claude/skills` directory at the repository's root. Discovery is automatic and takes place at session start, and the skills found are available to the agent for that session.

**Where each one is set**

| Feature | Configured on |
|---|---|
| Advisor | The agent's multiagent roster |
| Budget | A session, or a deployment for the sessions it starts |
| Inference geo | The agent's `model` object, with a per-session override |
| Repository skills | The mounted repository's root `.claude/skills` directory |